**`could not be created` with `ENOSPC` or `EDQUOT` in Claude Code**

On macOS and Linux, this startup error means Claude Code had no room for its private temp directory:

```text
Claude Code's temporary directory /tmp/claude-501 could not be created: the volume holding /tmp is full (ENOSPC). Free space on that volume, or set CLAUDE_CODE_TMPDIR to a directory on another one, then try again.
```

For `is full (ENOSPC)`, free disk space on the named volume or point `CLAUDE_CODE_TMPDIR` at another volume. For `your disk quota on the volume holding /tmp is used up (EDQUOT)`, delete files of your own on that volume that you no longer need.